**The Learning Style Plugin: An Overview**

The Learning Style Plugin lives in the folder `plugins/learning-output-style` of Anthropic's `claude-plugins-official` GitHub repository. It takes an output style called Learning, which was never shipped, joins it with explanatory functionality, and delivers the result as a SessionStart hook.

The SessionStart hook injects additional context into every session. That context instructs Claude to teach interactively, with the user writing key parts of the code. Once the plugin is installed, it activates automatically at the start of each session and needs no additional configuration.

The injected instructions encourage two modes of working:

- **Learning Mode** engages the user in active learning. Claude is encouraged to request meaningful code contributions when the work reaches a decision point.
- **Explanatory Mode** supplies educational insights about implementation choices and about patterns in the codebase.

One mode asks the user to produce code, and the other explains the choices behind the code. Both come from the instructions that the plugin adds at the start of the session.

The plugin's README states the reasoning behind this design: "Learning by doing is more effective than passive observation." It says the plugin changes the interaction with Claude from "watch and learn" to "build and understand," and that users develop practical skills through hands-on coding of meaningful logic.